A company that serves Claude to customers under Enterprise Frontier Safeguards (EFS) sends two kinds of Claude API traffic, and it labels them differently. Calls for its own purposes go out from its internal organization with no customer ID attached. Calls on behalf of an onboarded customer name that customer every time: the company takes the user profile ID stored with its customer record and places it in the `anthropic-user-profile-id` request header.